**A session's view of the profile stays fixed in srt**

So that a session sees the same user profile from its start to its end, Anthropic Sandbox Runtime (srt) on Windows (alpha) writes, refreshes and removes the profile read grant only when none of the user's sandbox sessions or commands is active. Attempting these during a session, or uninstalling, changes nothing:

```
srt-win profile grant
srt-win profile forget
```

The same holds for the library call `grantWindowsProfileRead()`. The failure identifies each blocking process as a session or command, a holder of a session grant or deny, or one running on a kept write root, under `kept_grants_in_use` or `profile_grant_blocked_by_session`.